**Preserved thinking on the Claude API: who needs to migrate**

On models with preserved thinking (Claude Fable 5.2, Claude Mythos 5.2, Claude Fable 5.1, Claude Mythos 5.1, Opus 5.5 and later, Sonnet 5.5 and later, and Claude Haiku 5.5), the `signature` on each `thinking` block records the conversation that produced it. That record covers the top-level `system` prompt, the set of `tools`, and every message before the block. When an application sends the transcript back, the Claude API recomputes the record from what it received and requires a match.

The harness is the application code that assembles each request. One question decides whether it needs any work: between two requests of a conversation, does it change earlier turns, the system prompt or the tool list? If the answer is no, counting indirect changes as well as direct ones, there is nothing to migrate.

Indirect changes are easy to miss, because the request-building code can look entirely append-only. The bytes served behind a URL can change. An MCP tool list that is not pinned can differ from one request to the next. A proxy can alter the request on its way to the API. Each of these counts as an edit in the same way that rewriting an old message does.

A harness that does make such edits replays thinking blocks that no longer fit their conversation. Where the API enforces the check, it rejects such a request with a 400 error by default. The alternative, `drop_block`, has the API discard the mismatched blocks and carry on, and it applies only when the caller opts in.